**One container per customer session?**

*Each of our users gets a session. If one agent writes a scratch file, might another user's agent stumble on it?*

Not through the filesystem, provided you use a cloud environment. There, Claude Managed Agents (beta) gives every session its own isolated Linux container, and sessions share no filesystem state. A scratch file written by one session's `bash` or file tools does not show up in another session's container.

Memory stores are the thing to check. When several sessions attach the same memory store, they share that store. If two users' sessions should have nothing in common, do not attach one store to both.